**Does the system prompt need its own cache marker?**

When a document in the user message already carries `cache_control`, the answer is no. Take a support app with a system prompt and a marked warranty document: both end up cached from that one marker. Claude API prompt caching covers all content that precedes the marked block, plus the block itself, and a system prompt always precedes the messages. The reason is the order in which a request's parts are always arranged, which is tools, system prompt, messages.